# How to prepare a containerized `claude -p` job for Claude Code 2.1.325

Claude Code 2.1.325 (November 13, 2026) changed several behaviors that affect non-interactive `claude -p` runs in clean containers. Work through these steps before updating the image.

1. **Allow for a slower first start.** With no cached account data, `claude -p` was changed to wait for that data before sending its first request. A first run in a clean environment can begin a few seconds later.

2. **Trust mounted worktrees and submodules.** When a git worktree or submodule is mounted into a container, `-p` runs and SDK runs apply the allow rules in `.claude/settings.local.json` only once the folder is trusted.

3. **Check the proxy.** If `ALL_PROXY` is the only proxy variable set, plugin marketplace and plugin downloads use a CONNECT tunnel as of this release. They fail behind a proxy that refuses CONNECT.

4. **Set the context window for gateway model names.** The release extended `CLAUDE_CODE_MAX_CONTEXT_TOKENS` so that it also sets the context window of unrecognized model IDs beginning with `claude-`. A gateway's `claude-sonnet-latest` is one such ID.

5. **Revisit the spending cap if the job uses mods.** A mod's `$.model.complete` and `$.model.classify` calls began to count toward `--max-budget-usd`. The same calls were added to `/cost`, `$.session.usage()` and the cost and token metrics, so totals for a job that makes them include that usage.